A logistics company runs a freight-quoting assistant on Claude through Google Cloud's Agent Platform. Its infrastructure lead has one question before adopting extra safeguards: where would copies of the conversations end up, and would they sit in storage that the company controls?

Enterprise Frontier Safeguards (EFS) answers this directly. On Google Cloud's Agent Platform, EFS keeps encrypted copies of the prompts and responses that it covers, and those copies are held in Cloud Storage buckets inside the customer's own Google Cloud project. For the logistics company, covered quoting prompts and Claude's replies would be stored, encrypted, in buckets belonging to its project.

EFS is in beta. Google's EFS documentation lists the supported models and the enrollment steps, so the lead should check there whether the assistant's model qualifies, then contact the Anthropic account team for access.